Customers of a home-appliance brand report that after dropping out of a support session, they cannot get back into it. The product manager wants to know what could be at fault before assigning the ticket. For Zoom Contact Center, the Zoom plugin's troubleshooting guide "Common Drift and Breaks" treats this as a failing rejoin flow and names three likely causes. The scheme or host of the deep link, the URL that opens the app, may be mismatched. The rejoin URL or the web relay page may not be configured. The app's lifecycle hooks or context may not be initialized. These are listed as likely causes, not a diagnosis, so the ticket carries all three. The Zoom plugin is a partner-built Claude plugin in the anthropics/knowledge-work-plugins repository.